**I normally leave the permissions block out of my workflow YAML. Is that fine for claude-code-action too?**

No, the recommendation is the opposite. The first best practice in the FAQ for Anthropic's Claude Code Action is to "always specify permissions explicitly" in the GitHub Actions workflow file. One permission shows why writing them out matters: if you use the default GitHub App authentication, the workflow must include `id-token: write`, because the Claude GitHub app requires an OIDC token to function. The FAQ names the missing permission as the thing to fix when OIDC authentication errors appear, and shows this block:

```yaml
permissions:
  contents: read
  id-token: write # Required for OIDC authentication
```